A lab-equipment booking system gets structured JSON from `claude-sonnet-5-5` and leaves the choice of substitute to the platform. Its maintainer expected a newer model to take over refused requests, but none ever does.

In server-side fallback on the Claude API (beta, header `server-side-fallback-2026-07-01`), special rules apply when a request has a schema and the requested model is Claude 5.5 or earlier. With `fallbacks: "default"`, the API skips models later than Claude 5.5, so the refusal can stand. The only way to reach such a model is to list it in `fallbacks`.

Listing it brings two caveats. The attempt follows the later model's rules, so in rare cases it stops with `schema_enforcement_failed`. And if the request also has a strict server tool other than code execution, the API returns a 400 error.